Fatima leads identity management at a university. Staff already sign in to their applications with one institutional account, and she wants access to Model Context Protocol (MCP) servers controlled from that same central place, not server by server.

The MCP extension that fits is Enterprise-Managed Authorization. It provides centralized access control via an enterprise identity provider (IdP), the system that enforces policy across an organization's applications. With it, employees access MCP servers through their organization's IdP, which is the arrangement Fatima is after. The extension is official and is specified in the modelcontextprotocol/ext-auth repository on GitHub. Before planning a rollout, Fatima should verify the MCP clients her staff use: support varies by client, and Enterprise-Managed Authorization works only with a client that explicitly supports it.